**Hourly buckets with a chat and session tag: alone, yes; with projects, no**

An hourly report of up to 3 days can group by one chat and session tag when nothing else is in `group_by[]`, just as it could with one project tag. Add `claude_project_id`, and `1h` and `1m` stop being valid: `time_bucket_width` (`timeBucketWidth` in Java and PHP, `TimeBucketWidth` in C# and Go) has to be left unset or be `1d`. This is one of two differences from project tag limits, the other concerning combinations with further tags, for `tags.claude_apps[<key>]` in Claude Platform's Usage and Cost Analytics API (beta, header `analytics-usage-cost-2026-08-24`).